**Q: Can I just pass the string "xlsx" to turn on Anthropic's Excel Skill in the cookbook's Python code?**

A bare string isn't the form used there. In the Claude Cookbook notebook "Claude Skills for financial applications" (October 15, 2025, Anthropic Python SDK 2.0.0 or later), an Anthropic-provided Skill is specified as an object inside a list, with three keys: `type`, `skill_id` and `version`. For Excel it looks like this:

```python
[{"type": "anthropic", "skill_id": "xlsx", "version": "latest"}]
```

The notebook passes that list as the third argument to `create_skills_message`, its own helper function for generating a document. It keeps the list wrapper even when a call uses only one Skill.